`FOLLOW_UP_PROMPT` is the instruction that the Claude Cookbook's scheduled repository reviewer (Claude Agent SDK, Python) sends to a resumed session. Its opening step makes the agent list the repository's files again and read the sources as they stand now. The prompt then names what the structured reply must hold:

- `previous_review_id`: the id of the most recent earlier review
- `previous_finding_ids`: the finding ids which that review reported
- findings that still apply, under their earlier ids
- `resolved`: ids of earlier findings that no longer apply
- anything newly wrong, as a new finding
- `review_id`: the new review's id, echoed back